**The Models tab of a Claude Enterprise custom role**

The Models tab sits next to Connectors when an admin opens or adds a role under Organization settings > Roles on a Claude Enterprise plan. It does three things: controls which Claude models the role can use, caps the maximum effort level per model, and sets the model that new conversations start on. Configuring it is optional. Left untouched, a new role can use every model enabled at the organization level, at any effort level, and starts on the organization default model.